When her newsroom opened a new workspace in its Anthropic organization, Aisha, the IT lead, needed to see which workspaces were already attached to one of the organization's rules and then attach the new one. She had been tracking the pairings in a spreadsheet.

The Anthropic TypeScript SDK has a beta sub-resource for a federation rule's workspaces: `client.beta.organization.federation.rules.workspaces`. Its `list` method sends GET /v1/organizations/federation_rules/{federation_rule_id}/workspaces and returns a `BetaFederationRuleWorkspacesPageCursor`. Its `add` method sends POST to the same path and returns a `BetaFederationRuleWorkspace`. Both take the federation rule's ID as the first argument, followed by a params object.

```ts
const ws = client.beta.organization.federation.rules.workspaces;
const page = await ws.list(federationRuleID, { ...listParams });
const added = await ws.add(federationRuleID, { ...addParams });
```

`client` is the SDK client; `listParams` and `addParams` stand for the parameters of each request.